Grading 1,500 science-fair abstracts, one agent per abstract, fails with an error partway through an education nonprofit's job, although last month's batch of 600 finished cleanly.

The nonprofit's self-hosted Claude Managed Agents server is enforcing `workflows.max_agents_per_run`. This setting counts every agent that a single dynamic workflow run starts in total, not only those active at one moment, and a run that requests more than the cap ends in an error. The default is `1000`, which explains why 600 passed and 1,500 did not.

How far the cap can be raised depends on the server's store. With `store.backend: postgres` the maximum is `10000`, and with `memory` it is `2000`. The minimum is `1`. A value of `1500` is valid with either store. The matching environment variable is `CMA_WORKFLOWS__MAX_AGENTS_PER_RUN`, though the value belongs in the YAML settings file, followed by a server restart.